**Max number of images per request to Claude?**

The cap depends on where you send them and, on the API, on the model's context window:

| Where | Maximum images |
| --- | --- |
| Claude API, models with a 200k-token context window | 100 per request |
| Claude API, all other models | 600 per request |
| claude.ai | 20 per message |

So a set of 150 scanned pages exceeds the count for a model with a 200k-token context window, but falls within the 600-image count that applies to the other models. The count is only one ceiling: the request size limit, 128 MB on the first-party Claude API, can be reached first.